**Q: I'm new to this and not much of a query writer. If we add Origin to Claude, do I have to learn some special syntax, or can I just ask normal questions? And what kind of questions?**

Normal questions are the intended way in. The listing for the Origin plugin in the Claude marketplace says you can ask Claude in plain English about AI agent activity across your endpoint fleet, the devices your organization runs. It names four things you can ask: which agents are running, who is using them, which prompts are being issued, and what files the agents are touching. A question such as "Which AI agents are running, and who is using them?" fits that description.